**Glossary: the verdicts used in Claude API latency work**

The claude-api skill's `/claude-api latency-optimize` workflow, which shortens the time a Claude API application takes per completed task, gives a handful of ordinary phrases strict meanings.

**Eval.** The project's own test of answer quality. It is the only thing that can establish that a faster setup still answers as well as the old one.

**Win.** A change backed by two pieces of evidence, both gathered on the application's actual workload: an eval result showing that quality held, and a measurement showing that the wait fell. One without the other does not earn the word.

**Proposal.** A change that lacks that evidence. In a project with no eval, every change remains a proposal, however good the timings look.

**"Quality not checked".** The label attached to timings taken in a project that has no eval. It tells the reader that seconds were measured and answers were not.

**"Adds no cost".** A statement about dollars only. It says that the bill does not rise, and it says nothing about what the model returns. Until the eval has run, such a change may not be described as free, as safe, or as unable to alter answers.

**"Can't tell".** The verdict when the gap between the current setup and the change sits inside the noise of the measurement. It is a result and is reported as one.

**"No changes recommended".** The verdict when the investigation finds nothing worth applying. It also counts as a result, on the same footing as a measured speedup.